**Q: New admin here. Once blocking is live, what happens between a member picking a file on claude.ai and my server's answer taking effect?**

File checks (beta, Claude Enterprise) enforce a decision when **Check files** and **Enforce verdicts** are on, shadow mode is off, and the upload falls inside the rollout percentage. For a covered upload:

1. Anthropic checks the file against your size limit. An oversized file is refused by default, and nothing is sent.
2. Anthropic reads the sensitivity labels.
3. Anthropic sends your AI security server a request called a file frame while the upload waits.
4. Your server returns a verdict within your **File verdict timeout (ms)**.

An `allow` lets the file proceed as usual. A `deny` refuses that upload: Anthropic doesn't store the file or pass that upload to Claude.